"Send Your First Message" is an example file in the team-chat skill of the Zoom plugin, a partner-built Claude plugin kept in the GitHub repository anthropics/knowledge-work-plugins at `partner-built/zoom-plugin/skills/team-chat/examples/send-message.md`. Its full heading reads "Send Your First Message (Team Chat API)". The example covers the Zoom Team Chat API, in which messages go out as the authenticated user. It gives the endpoint to call, a minimal JSON payload and a short list of common pitfalls.